**`EnterWorktree` output in the Claude Agent SDK for TypeScript**

`EnterWorktree` is a tool whose result describes a git worktree, which is an additional working directory attached to a git repository. The TypeScript Agent SDK types that result as `EnterWorktreeOutput`. It has three string fields. `worktreePath` and `message` are required, and `worktreeBranch` is optional, so code that reads the branch should handle `undefined`.

```typescript
type EnterWorktreeOutput = {
  worktreePath: string;
  worktreeBranch?: string;
  message: string;
};
```